**Our CFO assumes roughly half of an agent's input gets served from Claude's prompt cache. Is that a fair planning number?**

It is low compared with what production traffic showed. Prompt caching lets a request reuse a previously stored prompt prefix at the cache-read price. Anthropic aggregated first-party Claude API usage for the 14 days ending August 23, 2026, counting only the direct API product and excluding Anthropic-internal organizations. Among organization-days (one organization's traffic on one day) classified as agent loops, the median read 84.2% of all input tokens from the cache, and the upper quartile read 91.7%. About 72% of coding organization-days read 80% or more. The classification required that caching was in use, so agents running without it are not represented.